A developer who wants to see a Linux program join a Zoom Video SDK session from start to finish needs four pieces: JWT generation, session configuration, event handling and cleanup. All four appear together in one working example inside the partner-built Zoom plugin for Claude, kept in Anthropic's knowledge-work-plugins repository on GitHub. That example is titled "Session Join Pattern - Complete Working Example" and lives at `skills/video-sdk/linux/examples/session-join-pattern.md` under the plugin's directory.